Request bytes serve as the health check for a message thread on the Claude API. A thread is supposed to let calls after a conversation's first send only new messages, but it can fail silently and send the whole conversation again. Use the byte sizes to count the large requests that come after the first call, and report that count beside every timing figure.